Claude Platform on AWS gives developers four model families to use with async tools in Claude Managed Agents, a beta feature that lets an agent respond while tool calls run. The choices are Claude Haiku 5.5; Claude Sonnet 5, 5.5, or 5.6; Claude Opus 4.8, 5, 5.5, or 5.6; and Claude Fable 5, 5.1, or 5.2. No Claude Mythos model is listed for the feature on this platform.